**My UI shows the little comment Claude makes before it calls a tool. I read it from `text` blocks, but after switching models the comments vanished. Where did they go?**

They may be arriving in a different block type. In the Claude API, a remark that Claude makes before a tool call takes one of two forms. It can be a `text` block, or, on some models, a progress update inside a `thinking` block.

A UI that reads only `text` blocks will miss the second form. If your app works with several Claude models, handle both cases, and inspect the `thinking` blocks ahead of the `tool_use` block before concluding that Claude made no remark.